Transcript syncing, in an app like the Claude Agent SDK's Simple Chat App demo, is the work of persisting and restoring the SDK's conversation transcripts. It is needed for Agent Sessions to be persisted across server restarts. The Claude Agent SDK maintains internal state for multi-turn conversations, and that state must be synced with the app's own storage. The developer handles this when moving the demo toward production.